A small GPU card can still host a binder-design run if the largest structure predictor is removed from the in-session screen and reserved for the held-out check. Memory exhaustion and general slowdown usually come from loading several tools together or from batch sizes chosen for a bigger card. Loading a single tool per run, with batching done inside the run, addresses the first cause, and recording the card's memory in the `TOOLS.md` tool file is also advised. These measures are from the troubleshooting guidance of Binder Gauntlet in the anthropics/life-sciences repository.